A failure class is the tag attached to each entry in `errors.jsonl`, the sidecar where a Claude API eval stores attempts that produced nothing scorable. The classes are harness/serving error, timeout and served-model mismatch. These attempts never go into `results.jsonl`. Written there, they would take up the `(case, rep)` slot (the place for one repetition of one case), block the run from resuming, and count a plumbing problem as a failure by the model.